**So in the Anthropic Ruby SDK a later header value replaces an earlier one, except for `anthropic-beta`. Have I got that right?**

That is how `Util.normalized_headers` works. It is last-wins by design, because signed headers, a multipart `content-type` and a caller's `authorization` all rely on replacing. `anthropic-beta` is its one comma-joined exception. Beta flags come from three places: the `betas:` param, per-endpoint defaults injected by the code generator, and OAuth. The repository's CLAUDE.md says all of them have to survive. It also advises that in hand-written code the generated `AnthropicBeta::*` constants age better than date literals.